# Worked Example: Scoring One Python Test Case

This example follows a single test case through the Python evaluation from the Claude Academy course "Claude with Google Cloud's Vertex AI", which scores generated code with a code grader (syntax and format) and a model grader (task following).

**1. The test case.** Its `format` field tells the code grader which validator applies. Putting that field in the example output structure of the dataset generation prompt produces it automatically.

```json
{
    "task": "Create a Python function to validate an AWS IAM username",
    "format": "python"
}
```

**2. Validator selection.** `grade_syntax` reads the field. The value `"json"` selects the JSON validator, `"python"` selects the Python one, and anything else goes to the regex validator.

```python
def grade_syntax(output, test_case):
    if test_case["format"] == "json":
        return validate_json(output)
    if test_case["format"] == "python":
        return validate_python(output)
    return validate_regex(output)
```

**3. The syntax check.** This case lands in `validate_python`, which parses the output to an abstract syntax tree.

```python
import ast

def validate_python(text):
    try:
        ast.parse(text.strip())
        return 10
    except SyntaxError:
        return 0
```

**4. The combined score.** Inside `run_test_case`, the course's function for a single case, the two scores are averaged. `grade_by_model` is the model grader.

```python
model_grade = grade_by_model(test_case, output)
model_score = model_grade["score"]
syntax_score = grade_syntax(output, test_case)

score = (model_score + syntax_score) / 2
```

Suppose the model grader returns 8. Output that parses scores (8 + 10) / 2 = 9, while output with a `SyntaxError` scores (8 + 0) / 2 = 4.

**5. Interpretation.** Running the full evaluation gives a baseline. That number is not inherently good or bad; the useful question is whether refining the prompt raises it.